**Plugins and `allowedEgressHosts`**

Plugins in Claude Desktop on third-party (3P) can add components that the egress allowlist, `allowedEgressHosts`, doesn't restrict. A command-line tool that a plugin adds to the sandbox of Claude's virtual machine can reach the hosts its plugin declares, whatever the list holds. Outside the virtual machine, the list doesn't limit the language servers that plugins add, and it doesn't limit command hooks. Claude Code starts both of those outside its sandbox, which is why the list doesn't apply to them.